An operations engineer at an insurance firm saves each day's Claude usage figures once and never touches them again. Later a colleague pulls the same dates and gets slightly different numbers, and the two suspect a bug.

This is expected behavior of the Get Activity Summaries endpoint (`GET /v1/organizations/analytics/summaries`), part of the Claude API's beta organization analytics for Claude Enterprise organizations. Its data is typically available with a 1-day lag and may be revised by a few percent over the following days. The engineer's job can request recent days again and overwrite the stored values.

The lag also varies by query, so one day is typical and not guaranteed. When a requested date is too recent, the error names the latest available day, which tells him what to ask for. Calls need an API key with the `read:analytics` scope.